A handmade-pottery marketplace generates listing text in Python. Its developer has written `fetch_okta_token`, a no-argument function that posts to Okta's `/v1/token` endpoint and returns the `access_token` string. His first instinct is to call it once and pass the resulting string to the Claude client.

For Workload Identity Federation (WIF), the Anthropic Python SDK provides `WorkloadIdentityCredentials`, given to the client as `credentials=`. Hand over the function itself, without parentheses, since the SDK calls it each time the Anthropic access token approaches expiry.

```python
import os
import anthropic
from anthropic import WorkloadIdentityCredentials

client = anthropic.Anthropic(
    credentials=WorkloadIdentityCredentials(
        identity_token_provider=fetch_okta_token,
        federation_rule_id=os.environ["ANTHROPIC_FEDERATION_RULE_ID"],
        organization_id=os.environ["ANTHROPIC_ORGANIZATION_ID"],
        service_account_id=os.environ["ANTHROPIC_SERVICE_ACCOUNT_ID"],
        workspace_id=os.environ.get("ANTHROPIC_WORKSPACE_ID"),
    ),
)

message = client.messages.create(
    model="claude-opus-5-6",
    max_tokens=1024,
    messages=[{"role": "user", "content": "Describe a speckled stoneware mug."}],
)
```

The other four arguments identify the federation rule, organization, service account and workspace. The request to `claude-opus-5-6` is an ordinary `client.messages.create(...)` call.